# Flash cards: the first event of a Claude Managed Agents session

In Claude Managed Agents, a session is one run of an agent, and the kickoff is what sets it working.

**Card 1.** *An agent must produce one cleaned dataset. Which kickoff?*
`user.define_outcome` with a rubric. It is the default whenever the job is a single deliverable.

**Card 2.** *What is the rubric for?*
It holds the criteria for grading. The harness iterates on the work and grades it, continuing until the rubric passes.

**Card 3.** *Can you send `user.message` as a kickoff alongside the outcome?*
No. Choose one kickoff, never both.

**Card 4.** *A person steers the agent through a chat window. Which kickoff?*
`user.message`, because the session is conversational.

**Card 5.** *The agent fields one request after another from a sales team. Which kickoff?*
`user.message` again. A stream of questions or requests is the second case for it.

**Card 6.** *The run closes stale tickets in a tracker and leaves no file behind. Which kickoff?*
`user.message`. Changing records in an outside system, as opposed to producing an artifact, is the third case.

**Card 7.** *The job recurs on a schedule. Who starts each session?*
A deployment does. You skip the per-session kickoff and create the deployment instead.

**Card 8.** *Which call creates a deployment, and what does it take?*
`deployments.create()`, given `schedule` and `initial_events`.

**Card 9.** *What happens when a deployment fires?*
The firing creates a session autonomously, without your code creating it.